**Planning a quarterly look at how agent memory evolved**

A review held every three months cannot count on a Claude Managed Agents memory store (beta) still holding all of that period's changes. Past snapshots might be deleted once they are more than 30 days old, and only the recent snapshots of live memories are always kept. To have the complete sequence available at review time, copy it out while it is still retained. That means exporting the memory versions (the immutable `memver_...` records of each mutation) through the API.